A developer of a homework-grading tool upgraded his agent's multi-agent type and carefully resent its two approved helpers. Soon the agent was inventing helpers of its own and launching big background jobs, neither of which it could do before.

Defaults explain the change. When a Claude Managed Agents (beta) agent moves from `coordinator` to `multiagent_20261001`, two omitted settings come out enabled: `workflows`, which lets it start runs of a program that orchestrates many agents, and `subagents.inline_agents`, which lets it define subagents itself. To keep either off during the move, set it to `{"type": "disabled"}` in the same update:

```json
{
  "multiagent": {
    "type": "multiagent_20261001",
    "subagents": {
      "type": "enabled",
      "predefined_agents": [
        {"type": "agent", "id": "agent_01J8XkN5uT3vHpLqRfWdY2"},
        {"type": "agent", "id": "agent_01HqR2k7vXbZ9mNpL3wYcT"}
      ],
      "inline_agents": {"type": "disabled"}
    },
    "workflows": {"type": "disabled"}
  }
}
```

An agent with an advisor model needs `advisor` in that update too, or the advisor is disabled.